An escape-room business retires its pirate room, and the puzzle-planning assistant asks to clear the folder of notes about it. The developer's code refuses because the folder still holds files. For the Claude API's memory tool, whose files live under `/memories` in storage that the application controls, that refusal is too strict. The `delete` command covers files and directories alike, and a directory goes recursively, with everything inside it:

```json
{
  "command": "delete",
  "path": "/memories/rooms/pirate"
}
```

The same shape removes a single file, as in `{"command": "delete", "path": "/memories/old_file.txt"}`. One path is off limits. The tool description tells Claude that it cannot delete the `/memories` directory itself, so the handler should reject any `delete` aimed at that root while letting subfolders through.